Nine Claude models can produce up to 300k output tokens in batch processing, under a beta. Five are Opus models (5.5, 5, 4.8, 4.7, 4.6), three are Sonnet models (5.5, 5, 4.6), and the last is Claude Haiku 5.5. The list omits Claude Opus 5.6, Claude Sonnet 5.6, Claude Fable 5.2 and Claude Mythos 5.2. For the nine supported models, the higher limit applies on the Message Batches API with the `output-300k-2026-03-24` beta header.